**Q: How do new capabilities get added to MCP without rewriting the protocol?**

MCP 2026-07-28, the Model Context Protocol (MCP) spec release of July 28, 2026, handles this with a versioned extensions framework. The framework gives developers a formal path to add capabilities, such as interactive UIs and long-running work, without changing the core protocol. Two extensions ship under it in this release: MCP Apps and Tasks. Anthropic's announcement refers to this change as standardized extensions and lists it with the stateless core and auth hardening as one of the main changes in MCP 2026-07-28.